Marta is porting a library to TypeScript, and she keeps seeing separate agents puzzle over how to write the path in an import line. Each one works it out from scratch.

The rulebook template in Anthropic's Claude Code Migration Kit, `templates/RULEBOOK.md`, has a line for this under naming and output paths. It tells the user to record the import specifier convention for the target's module system, meaning the form a path takes when one file imports another. The instruction is to "decide once or every implementer rediscovers it."

The template's own example fits her case: TypeScript nodenext requires `./mod.js` specifiers for `.ts` files. Marta writes that convention into her rulebook. Since every implementer, reviewer and fixer reads the document before touching code, the answer reaches them all in advance.